**How a Claude Tag task moves from request to result**

Claude Tag puts Claude in a team's workspace, where people work with it in channels and direct messages (DMs). Most tasks begin when a person tags Claude in a thread and says what they want. Claude then reads what it needs, which means the messages and files in that channel plus any tools the team has connected. It does the task and posts the result in the same thread. Claude also tags the requester back, which keeps that person in the conversation. From there, the requester can read the result, reply with a change, or hand the thread to a teammate.

A tag is the usual starting point, but it is not the only one. Once Claude is active in a channel, it can pitch in on its own when it sees a way to help.

Response time depends on the size of the job. Most questions get an answer in a few seconds. Drafting a doc or fixing a bug takes longer, so Claude signals right away that it has taken the task, often with a quick reaction. It then works in the background and shows its progress, which frees the requester to do other things.

Where the request is made decides who sees the answer. A channel is open: everyone in it reads whatever Claude posts. A person's DM is private, and only that person sees what Claude sends. In the DM, Claude can also use tools that the person has connected to their own account, such as a calendar, email or docs.